**Agentic coding tools and incident response**

Agentic coding tools can automate incident response, according to Anthropic's guide on scaling agentic coding. These tools are AI systems that act as autonomous coding agents with minimal human oversight. The guide says that Site Reliability and DevOps teams can use them to build custom agents, and that those custom agents automatically triage and resolve on-call incidents.